Anthropic's Yoodli case study describes enterprise training before AI practice simulations: classroom sessions, recorded examples and occasional manager-led roleplays. The roleplays took significant manager time, and feedback quality depended on who was coaching. Call analytics could review a conversation only after it had happened. Enablement leaders had little visibility into who had practiced, how well they performed, or whether new messaging was being adopted. Derek Sessions, CTO of the AI roleplay company Yoodli, said that reps too often learned to handle critical conversations on live customer calls rather than through structured, repeatable practice.